An incident commander worries about two failures at once: a serious alert that nobody answers, and a bot that keeps re-escalating all night. The fictional policy in anthropics/oncall-kit's `examples/run1-webshop/ONCALL.md` addresses both. A page-severity finding left unacknowledged for **15 min** escalates once to `@eng-escalation`. The wording is "One escalation only — never a loop."

An ack has a strict meaning: a reply or 👀 from a person in the incident thread. Bot posts don't count. If the escalation also goes unacked, the terminal step is an @here in `#checkout-oncall` prefixed with `[UNACKED]`, with the rabbit-holes-eliminated list attached. The 15-minute timeout and the team name belong to the made-up web shop.